The client-intake skill in Anthropic's claude-for-legal legal-clinic plugin (`/legal-clinic:client-intake`) flags conflicts of interest but does not resolve them. During intake at a law school clinic, it has Claude check at minimum the names of opposing parties, any related parties, and positional conflicts, meaning a case that asks for something that would hurt another clinic client. Any conflict it finds is flagged and passed to the supervising professor for review.